**My numbers are scattered across several different apps, and I'm tired of comparing them one at a time. Can Coupler.io pull them together so I can work with them in Claude?**

According to its listing in the Claude marketplace, Coupler.io can do that. The listing calls the feature "Blend data across sources," meaning that data from multiple sources is combined and you interact with the result directly in your AI chat. A related feature, headed "Turn your data into dialogue," names three things you can do directly in Claude: analyze, explore and automate insights. Taken together, the listing's claim is that the combined data is available inside the conversation, so questions that span several of your sources can be asked in one place.